# Where a Claude API response keeps its refusal and fallback evidence

Three parts of a response describe what happened when `claude-fable-5-2` (Claude Fable 5.2) was called with the beta server-side `fallbacks` parameter, which re-runs a declined request on a fallback model in the same call. Each part answers its own question. The names below are those of the TypeScript SDK.

**`response.content`: where did the models change hands?** A block whose `type` is `"fallback"` names the model that declined in `block.from.model` and the one that continued in `block.to.model`. A turn contains one of these for each model that ran and declined in it. Sticky turns have no such block, so an absence proves nothing about which model served the request.

**`response.usage.iterations`: did a fallback run?** An entry with `type === "fallback_message"` says yes, on sticky turns as well. The field is read with `?? []`, and the result is always combined with `stop_reason`, because the fallback model may have refused too.

**`stop_reason` and `stop_details`: was the final result a refusal, and why?** A safety refusal sets `stop_reason` to `"refusal"` and supplies a structured `stop_details` object with a `category` and an `explanation`.

```typescript
const fallbackRan = (response.usage.iterations ?? []).some(
  (entry) => entry.type === "fallback_message",
);
if (response.stop_reason === "refusal" && response.stop_details) {
  console.log(response.stop_details.category, response.stop_details.explanation);
} else if (fallbackRan && response.stop_reason !== "refusal") {
  console.log(`Served by ${response.model}`);
}
```

Knowing which model answered also matters for the bill. A rescue is priced at the fallback model's own rates, with cache repricing handled automatically. If the first model declined mid-stream, that attempt is still charged at normal rates.